A 400 with `cannot_remove_last_rbac_role` is the Admin API's refusal of a request that would leave a Claude Console organization without an admin. The value is found in the response's `error.details.error_code`. It can come up, for example, when removing the sole admin:

```
DELETE /v1/organizations/users/{user_id}
```

The fix is a matter of order. Make someone else an admin first, then send the original request again.